Finding out whether Anthropic accepted a Claude Enterprise MCP tunnel's connect token means searching the `tunnel-client` log for two strings. A Docker Compose install does so from its deployment directory:

```bash
docker compose logs tunnel-client | grep -E "relay authenticated|at capacity"
```

A Helm install with the default name `mcp-tunnel` applies that filter to the gateway pods' logs:

```bash
kubectl -n mcp-tunnel logs -l app.kubernetes.io/component=gateway -c tunnel-client --prefix --tail=-1 |
  grep -E "relay authenticated|at capacity"
```

Helm adds a readiness test, where the `READY` column should read `2/2` for every pod:

```bash
kubectl -n mcp-tunnel get pods -l app.kubernetes.io/component=gateway
```